**Why an unopened Claude Design project can be deleted after moving**

A project or design system brought from standalone Claude Design into Claude can be deleted for good if it goes unopened long enough, whether it moves now or moved earlier. The clock starts on the move date, and opening or editing the artifact resets it. The cause is the organization's retention period, and the risk exists where that period covers artifacts, which is what moved items become in Claude.